A platform engineer at a logistics company accepts patches from a partner firm that works out of a fork. He expected the automated review to settle routine changes, yet on these pull requests its verdict seemed to carry no weight at all.

Claude Approvals behaves this way on purpose. Its policy rules can rely on classifiers, such as Code Review or a custom classifier. On a fork's pull request, no classifier's answer counts, Code Review's included, until a maintainer vouches for a commit. A maintainer is someone with write access to the repository.

Outside observe mode (where the check's title starts with **(observe mode)**), the engineer can vouch if he has write access. He reads the change, then posts `@claude approvals rerun` followed by the latest commit's full SHA as the comment's only text. Classifiers can then run for that commit, and those runs are billed.